If a saved slide deck from a Claude Enterprise chat turns out to contain only text, the download is not necessarily broken. Certain chat documents (Word, PowerPoint and some PDF files are examples) are kept by claude.ai as extracted text, with the name, `mime_type` and `Content-Type` possibly still pointing to the uploaded format. No Compliance API call recovers the original in that case. This is documented behavior of the file content endpoint, and the reliable test of format is the bytes it sends back.